The Claude Tag error "request blocked: this credential lists allowed API paths" (HTTP 403) is resolved by first comparing the path Claude used with the authorization server connection's **Allowed API paths** in your own records. If Claude used the wrong path, have it use one under a listed path. If Claude needs a path that isn't listed, change the allowed API paths. Editing **Path prefixes** in the **Edit connection** dialog doesn't add the path.